**Briefing: Spellbook's growth and its bet on foundation models**

**Company.** Spellbook builds Claude-powered tools for drafting and reviewing contracts. It launched in 2022 and serves both law firms and in-house legal teams, meaning legal teams that work inside a company.

**Size.** At the time of Anthropic's case study, Spellbook had reached 5,000 customers and 250 employees. The study reports that growth accelerated after the Claude-powered features launched.

**Fastest adopters.** In-house legal teams were taking up the product more quickly than other customers. The study's explanation is that each contract these teams automate makes the businesses they support faster. CEO and co-founder Scott Stevenson said of them, "They were just waiting for something that actually worked."

**Technical strategy.** Spellbook runs no model of its own. The team tried fine-tuning early, abandoned it, and put its effort into the engineering around foundation models, which Stevenson calls the harness. He summarized the result this way: "We've built an incredibly differentiated product by building on top of foundation models and capturing the gains of their continued improvement." The case study adds that each new model had pushed the ceiling higher and that Spellbook is built to capture whatever comes next.

**View of Anthropic.** Spellbook runs a suite of mostly Claude models on the Claude Platform. Jordan Weir, a Senior Engineer at the company, gave his assessment of the model provider: "There have been many times in the last three years that Anthropic was substantially ahead of anything anyone else was doing." Weir said that this led him to push a lot of features "into the Anthropic bucket."